**CA certificate requirements for MCP Tunnels**

The CA certificate is the one an organization uploads via `POST /v1/tunnels/{id}/certificates` in MCP Tunnels (private beta). When it comes from the organization's own PKI and not from the setup binary, it must meet these conditions:

- It is a single PEM-encoded certificate of at most 8 KB.
- It has BasicConstraints with `CA:TRUE`, marked critical.
- It has a SubjectKeyIdentifier extension.
- Its KeyUsage includes `keyCertSign`.
- It is within its validity period.
- It uses RSA 2048-bit or larger, or ECDSA P-256 or larger, with a SHA-256 or stronger signature.